Skiers at a mountain resort type "are the Eagle, Summit and Valley lifts running?" into the resort's chat app and only ever hear about Eagle. The developer's Python code takes one tool request from each reply and ignores the rest.

On the Claude API, a tool request is a `tool_use` content block, and one response can carry several. With independent calls to make, such as three unrelated lift lookups, `claude-opus-5-6` might return them together. The code has to walk through all of `response.content`, run each block whose `type` is `"tool_use"`, and send every result back in one user message:

```python
tool_results = []
for block in response.content:
    if block.type == "tool_use":
        result = run_tool(block.name, block.input)
        tool_results.append({
            "type": "tool_result",
            "tool_use_id": block.id,
            "content": json.dumps(result),
        })

messages.append({"role": "assistant", "content": response.content})
messages.append({"role": "user", "content": tool_results})
```

Here `run_tool` is the developer's own function that queries the lift system.